**`applyFlagSettings({ ultracode: true })` and effort level**

`applyFlagSettings({ ultracode: true })` requests Ultracode in a Claude Agent SDK for TypeScript session. Version 0.3.284 changed it to keep the current effort level rather than switch to `xhigh`. An `effortLevel` that changes the level without `ultracode` turns Ultracode off. That version also added two fields to `getSettings()`: `applied.ultracodeAvailable` says whether the session can run Ultracode, and `applied.ultracodeRequested` says whether it is requested, independent of whether it is in effect.

```ts
applyFlagSettings({ ultracode: true })
```